**Display name** is the first value that the **Add key** dialog box collects when you register a Google Cloud KMS key as a customer-managed encryption key (CMEK). The provider comes next: select **Google Cloud KMS**, which Claude Enterprise always needs and Claude Platform needs only if the dialog box asks. Then paste the key's full resource name into **Key resource name**. Check that the key has the **Organization label** shown in the dialog box before you click **Add**. On Claude Enterprise, adding the key can't be undone.